The Zoom plugin's Video SDK Flutter preflight runbook, found in the anthropics/knowledge-work-plugins repository, adds a note about wrapper platforms to its first check, the one on the integration surface. It reads: "Wrapper platforms require JS/native bridge synchronization checks." In other words, when an integration runs through a wrapper, the runbook expects the developer to verify that the JS side and the native side of the bridge stay synchronized.